**Sending input to a session in the middle of a turn**

A slash command sent while a Claude Code turn is still running waits and executes once the turn has ended, unless the command is `/stop`. A reply reaches the session as a queued message. Both behaviors belong to one change to `claude agents`, which shipped in Claude Code version 2.1.287 on October 1, 2026.